# Worked Example: Extending a Weather Tool's Result

Suppose a developer is building an MCP (Model Context Protocol) server with the tool-design reference of the `build-mcp-server` skill (`mcp-server-dev` plugin, anthropics/claude-plugins-official). The starting point is the reference's `get_weather` tool. Its call to `server.registerTool(...)` declares two sets of Zod fields side by side:

```typescript
inputSchema: { city: z.string() },
outputSchema: { temp: z.number(), conditions: z.string() },
```

The handler gets `data` from `await fetchWeather(city)` and returns it in two forms:

```typescript
return {
  content: [{ type: "text", text: JSON.stringify(data) }],
  structuredContent: data,
};
```

The developer's first idea is to delete the `content` line, since `structuredContent` already holds the typed output. The reference advises against this. Some hosts do not read `structuredContent` yet, so the text fallback should always be included for backward compatibility.

Next comes a hypothetical temperature chart. Charts, along with screenshots and diagrams, are what `image` content is for, and its data is base64:

```
{ type: "image", data: base64, mimeType }
```

A spoken forecast would be TTS (text-to-speech) output. The reference assigns that, together with recordings, to `audio` content:

```
{ type: "audio", data: base64, mimeType }
```

The last addition is a short note explaining the `conditions` values, which is small and needed on every call. An embedded `resource` fits, because it places the full content inline in the tool result. Its inner object holds a `uri`, a `mimeType`, and the content itself as either `text` or `blob`:

```
{ type: "resource", resource: { uri, text|blob, mimeType } }
```